**Missing or `null` fallback credit token**

The fallback credit token, which a retry redeems for a cache credit after a Claude model refuses a request, is not present on every refusal. When it is absent, send the retry without a token. Its form tells you why it is absent. A field that is missing altogether is fixed by sending the `fallback-credit-2026-07-01` beta on the first request. A field that is present with the value `null` most commonly means that the refused request read nothing from the cache.